**Async calls: exclusions that depend on the call**

An async call is a Claude API tool call that gets a running result first and its output later. Beyond the requirement that the tool be custom, three circumstances rule a call out. The first is programmatic tool calling, where Claude's code made the call. The second is a request that no longer defines the call's tool. The third is a result that has `tool_reference` blocks; those blocks go in one final result, sent as the call's first result once the tool has finished.